`~~chat` is the placeholder for the chat connector category in the design plugin of Anthropic's knowledge-work-plugins repository. In the plugin's files it means whatever chat tool the user has connected. Slack is the MCP server included for this category, where an MCP server is the connector that attaches a tool to the plugin. The connector table in CONNECTORS.md gives one other option for chat, Microsoft Teams.